**Giving the Claude Office add-in credentials that an MCP server accepts**

When an MCP server refuses the Claude for M365 add-in with HTTP 401 on a third-party platform deployment, decide how the server should authenticate the connection. To send a configured credential, make sure one is present and that its name and value remain valid on the server. For a server listed in `mcp_servers`, that credential belongs in the entry's `headers`. To have each user sign in through OAuth, the entry's `discover` key is the one to change:

```json
"discover": true
```